**`warn` has two meanings in a Plugins API scan assessment**

`warn`, a value of `content_scan.assessment` in the Claude Enterprise Plugins API, should not be read as "minor finding" by default. It is returned when the plugin scan found something that does not block use, and also when a failed scan was allowed in claude.ai. To see what was flagged, read `content_scan.reason`, which names the main concern for `warn` just as it does for `fail`. That field is `null` if the scan reported no concern.